**I manage a long list of ad accounts but I'm not an agency. Can I still use the weekly check in PaidSync.ai's Claude plugin?**

Yes. Despite its name, agency-weekly-check is described as being for an agency or for anyone running many ad accounts. It is one of the skills in Google Ads and Meta Ads Skills by PaidSync.ai, a plugin in the Claude marketplace. PaidSync.ai says the skill triages every client account in one pass and ranks each one. It works from three inputs: a weekly manager account export, the client targets sheet and a disapproved ads export.